A retailer's engineering group sends its model traffic through one internal gateway. Jonas, who maintains it, notices that Claude Code requests from developers on Claude Models on Google Cloud (Anthropic managed) never pass through.

Claude Code has an endpoint override for this service. `ANTHROPIC_GOOGLE_CLOUD_BASE_URL` replaces the endpoint URL for Claude Models on Google Cloud (Anthropic managed), for example when routing through an LLM gateway. Jonas asks developers to set it to the gateway's address:

```bash
export ANTHROPIC_GOOGLE_CLOUD_BASE_URL="<gateway-url>"
claude
```

Adding the `export` line to `~/.bashrc` or `~/.zshrc` keeps it for every session. With this variable set on Claude Code v2.1.307 or later, `ANTHROPIC_GOOGLE_CLOUD_WORKSPACE_ID` is not required; on earlier versions it still is. Google Cloud's Agent Platform has its own endpoint override, `ANTHROPIC_VERTEX_BASE_URL`.